A golf course booking kiosk written in C# answers questions about playing conditions. Its developer has hand-written a `while` loop that sends a request, runs a weather function, builds the result, and resends, with a counter to stop runaway cycles.

The C# SDK's tool runner, in beta, replaces that code. It runs tools when Claude calls them, handles the request/response cycle, and keeps the conversation state. `client.Beta.Messages.ToolRunner` takes three things: a `MessageCreateParams` object, a list of tools, and `maxIterations`, which bounds the loop as the counter did. The runner is consumed with `await foreach`, receiving one response message per iteration. Here `getWeatherTool` is a tool already defined with the SDK helpers.

```csharp
var runner = client.Beta.Messages.ToolRunner(
    new MessageCreateParams
    {
        Model = Model.ClaudeOpus5_6,
        MaxTokens = 1024,
        Messages = [new BetaUserMessageParam { Content = "What's the weather in San Francisco?" }],
    },
    [getWeatherTool],
    maxIterations: 10
);

await foreach (var message in runner)
{
    // Read each response message here.
}
```